The Playwright MCP (Model Context Protocol) server is visible in two ways when Claude uses it in Claude Code. A browser window opens so that you can watch the work, and tool calls in Claude's output carry the `playwright` server name along with the action, such as `browser_navigate`. A simple first prompt is:

```text
Use playwright to open https://example.com and tell me the page title
```

It is also useful for confirming that a page on your local dev server still renders after a change, or for walking through a bug report step by step.